**How to adjust one member of the browser use tool without touching the rest**

To change a setting for a single action of Claude's browser use tool, such as `hold_key`, you write that member's name as a key and give it an object holding `enabled`, `defer_loading`, or both. Those name-keyed objects live inside `configs`, one of the fields on the `browser_toolset_20260801` entry in a Claude API request's `tools` array. The same entry carries `type` and also accepts `cache_control` and `allowed_callers`.

```json
{
  "type": "browser_toolset_20260801",
  "configs": {
    "hold_key": { "enabled": false }
  }
}
```